Transferred to a new team, a staff engineer is told she will be working on the company's internal notification service. She does not know how it is put together or even where its code lives.

For this the Glean plugin for Claude offers the codebase-context skill. It gathers architectural context about an internal system, drawing on both code and documentation from across the organization. The skill is intended for requests to understand a system's architecture, to find its repos (code repositories) or to get an overview. Her two gaps match the first two uses. With the Glean plugin added to Claude, she can ask how the notification service is structured and which repos belong to it.